A cached Claude prefix can stop matching partway through the message history while tool definitions and the system prompt still hit the cache. One cause is a thinking block that isn't preserved on that request: the API drops it, and the prefix changes from that position forward. The prompt cache stays intact when the block is returned without modification to a model able to read it. This invalidation case is known as dropped thinking blocks.